Comparing a skill's use in Excel, Outlook, PowerPoint and Word means reading four separate session counts from the Claude API's Get Skill Usage endpoint, which Claude Enterprise organizations call with a `read:analytics` key. Each value is the number of distinct Office Agent sessions where the skill was explicitly activated; skills that are merely installed or listed do not count. Date-range values are approximate (typical error <2%), and aggregated rows may hold null. The paths are:

```
office_metrics.excel.distinct_session_skill_used_count
office_metrics.outlook.distinct_session_skill_used_count
office_metrics.powerpoint.distinct_session_skill_used_count
office_metrics.word.distinct_session_skill_used_count
```

All four belong to the row's `office_metrics` object.